**I've edited video for years and I'm curious what's under the hood. Does the Cardboard plugin really have tools for things like scene detection and loudness?**

It does: `detect_scenes` and `measure_loudness` both appear in the tool list for Cardboard, the AI video editor plugin in the Claude marketplace. Its tools for handling and analyzing media, grouped by name, include:

- Finding and fetching material: `list_media`, `probe_media`, `download_media`, `capture_web_page`
- Detection and captions: `detect_scenes`, `detect_silence`, `caption_from_transcript`
- Visuals: `filmstrip`, `grab_frame`, `look`, `matte_media`
- Audio: `measure_loudness`, `process_audio`

These thirteen are listed along with the plugin's other tools for projects, timelines and jobs.